The booking function in a clinic scheduling tool takes a nested time slot, a date in one exact format and an optional note. Its developer has been cramming sample calls into the prompt to show Claude what good arguments look like.

On the Claude API, samples can go in the tool definition itself, through the `input_examples` field. It is worth considering for complex tools: those with nested objects, optional parameters or format-sensitive inputs. The field takes an array of example input objects, and each must be valid against the tool's `input_schema`, the JSON Schema describing its parameters.

```json
{
  "name": "book_slot",
  "description": "Books one appointment. Use it after the user confirms a time.",
  "input_schema": {
    "type": "object",
    "properties": {
      "slot": {
        "type": "object",
        "properties": {
          "date": { "type": "string" },
          "time": { "type": "string" }
        },
        "required": ["date", "time"]
      },
      "note": { "type": "string" }
    },
    "required": ["slot"]
  },
  "input_examples": [
    { "slot": { "date": "2026-03-02", "time": "09:30" } },
    { "slot": { "date": "2026-03-04", "time": "14:00" }, "note": "Follow-up" }
  ]
}
```